**What happens to leftover Claude Team usage credits after an upgrade?**

An organization that bought usage credits for its Claude Team plan and hasn't spent them all does not need to use them up before upgrading, provided the new plan is usage-based. The remaining balance carries over and can be used after the migration. The plan type that receives this balance, and that charges for usage according to what is actually consumed, is the usage-based Enterprise plan.